User APIs and Meeting APIs in the Zoom Apps SDK differ in where they work. A running context is the Zoom client surface in which a Zoom App is loaded, and the partner-built Zoom plugin in Anthropic's knowledge-work-plugins repository marks User APIs as available in all eight contexts. Meeting APIs vary: they are fully available in `inMeeting`, `inWebinar` and `inCollaborate`, limited in `inImmersive` and `inCamera`, and unavailable in `inMainClient`, `inPhone` and `inChat`.